Wei coordinates volunteers for a food bank and has no patience for learning special phrasing to get software to cooperate. Her hands are often full of boxes, so she would rather talk than type, and she does not want to repeat on Friday what she explained on Monday.

With Claude Duet, the proactive agent that Anthropic offers as a research preview, users send messages in its app by text or voice, with no prompts or setup. Anthropic suggests messaging it like a trusted teammate. The whole history stays in one thread, and Claude Duet remembers what the user said before, so Monday's explanation carries forward. If Wei asks for something to be made, Claude Duet returns finished work, such as a doc, sheet or deck, for her review.